**How "Delete what Claude has learned about my writing" changes the Instructions field**

"Delete what Claude has learned about my writing", a setting under "Writing style" in Claude for Outlook, edits the Instructions field in two ways. First, it removes the draft preferences summary, unless the summary's marker lines or its opening words have been edited, or a line has been added between them. Second, it removes the writing-style note that add-in versions from April 13 to 17, 2026 added, together with anything else that sits between that note's marker lines.